**Confirmation, events, close: the life of an MCP push stream**

A push subscription for MCP events opens with a confirmation, continues with event notifications, and ends gracefully with an empty result called `StreamEventsResult`. The opening message, `notifications/events/active`, reports `cursor`, `truncated` and `heartbeatMs`. Each occurrence then arrives as `notifications/events/event`, and all notifications are tagged with the subscription ID in `_meta`. SEP-3415 (MCP Events extension, Final, created 2026-10-05) takes this pattern from the core `subscriptions/listen` stream and applies it to `events/stream`.

```json
{"jsonrpc":"2.0","method":"notifications/events/event","params":{"eventId":"evt_001","name":"email.received","timestamp":"2026-02-19T15:30:00Z","data":{"messageId":"msg_xyz","from":"dsp@anthropic.com","subject":"MCP spec review"},"cursor":"historyId_99842","_meta":{"io.modelcontextprotocol/subscriptionId":1}}}
```